Halfway through a Friday maintenance window, the operator behind a veterinary clinic network's appointment lookup has moved to a new signing authority and wants the old one gone before leaving. The lookup reaches Claude Enterprise through an MCP tunnel, and the team supplied its own certificate authority (CA) and key at deployment (`caSecret` on Helm, `--ca-dir` on Docker Compose).

The old CA has to stay until one check succeeds. Once each install serves the certificate from the new CA, test the tunnel with a tool call. After that test passes, ask an Owner (Owner or Primary Owner) to open the tunnel's page from **Organization settings > Tunnels** in claude.ai and revoke the CA with the old fingerprint under **Certificates**. Revoking early is risky because requests fail immediately on any install still using the revoked CA.